Spend that is higher than expected on retries of refused Claude requests can come from credit tokens that failed while the requests themselves went through. A best-effort retry behaves this way: it completes at the normal price when its token fails, and that charge is never credited afterward. The cause can be found by logging the response field `usage.fallback_credit.status.reason`, which belongs to fallback credit, a Claude Platform beta.